While reviewing a pull request, Anders notices that the Zoom sign-in handler accepts any response arriving at the return page. He wants a way to confirm that a response belongs to a sign-in his app actually started.

The OAuth state parameter does this. The zoom-oauth skill in the partner-built Zoom plugin (anthropics/knowledge-work-plugins) explains that the state parameter prevents CSRF (cross-site request forgery) and describes three steps. First, the app generates a random state value before redirecting the user to Zoom. Second, it stores that value in the session. Third, it verifies the value on the callback, the request that brings the user back to the app.

Anders can ask the author to add those steps to the handler. The skill covers the topic in `concepts/state-parameter.md`, and it lists that file next to PKCE in answer to "How do I secure my OAuth app?"